**Q: Full list of the back-office tools the commerce-agents Managed Agents merchant agent can call?**

The `merchant` MCP server in anthropics/commerce-agents gives the hosted agent 18 merchant tools.

- **Reads (10):** `get_business_snapshot`, `query_metrics`, `get_campaign_performance`, `search_listings`, `get_listing`, `get_inventory_alerts`, `get_order_issues`, `get_pricing_context`, `get_pending_changes` and `recall_memories`.
- **Staging (5):** `stage_listing_update`, `stage_price_update`, `stage_inventory_action`, `stage_promotion` and `stage_campaign`.
- **The remaining three:** `discard_change`, `save_memory` and `apply_change`.

Staging records a proposal and changes nothing live. Of the 18 tools, `apply_change` and `save_memory` are `always_ask` and pause for confirmation, while the others run without it.